# Claude Design: An Overview

Claude Design is a way to make visual work by chatting with Claude. It produces designs, interactive prototypes, one-pagers and similar pieces. It is one of the templates that an artifact in Claude can start from, so it is reachable in any chat, in Claude Code and from the Artifacts tab. On-canvas editing comes with it, and so does the user's design system, meaning the brand's colors, typography and component patterns.

**Availability.** The Free, Pro, Max, Ultra, Team and Enterprise plans all include Claude Design, and it is on by default. A standalone version of Claude Design existed earlier and closed on December 14, 2026.

**Conversation and canvas.** Two surfaces work together. The user describes a need in the conversation, and Claude generates a working design on the canvas next to it. A project typically passes through seven stages:

1. Start a design from a conversation or the Artifacts tab.
2. Attach or import the design system Claude should build with.
3. Add context, such as screenshots or a codebase.
4. Describe what to build.
5. Review the result on the canvas.
6. Refine it through chat, direct edits on the canvas or inline comments.
7. Export or share the finished work.

**Inherited branding.** Once an organization's design system has been set up, every new project inherits it automatically. Brand colors, fonts and components are already in place, and nobody has to upload assets or configure anything. On Team and Enterprise plans, sharing a design system with everyone in the organization, or setting the default, is reserved for an Owner or Primary Owner. The Free plan does not include design systems in Claude.